Noor, a studio production assistant, received the agency's brand handoff: font files, logos, icons, product photos, layered Photoshop and Illustrator originals, and some button code. She has to sort it so that Claude can use it.

A design system in Claude Desktop on third-party (3P) is a folder of plain brand files, and three subfolders cover this material. Fonts go in `fonts/` as `.woff2`, `.woff`, `.ttf`, or `.otf` files, and Noor should include only those whose license lets her share them. Logos, icons, and pictures go in `assets/`, with one folder for each group. Design source files such as `.ai`, `.psd`, and `.tiff` stay out.

The button code fits `components/`, which holds interface parts as code. That folder is optional, so she could leave it out entirely.